Working out where a Claude OpenTelemetry destination delivers traces depends on whether you gave it an override. Without one, the Claude API takes the base address, which may include a path prefix like the `/otlp` in `https://gateway.example.com/otlp`, and adds `/v1/traces` itself, so don't type that part. With one, the API uses the full address you supplied, for instance `https://gateway.example.com/custom/traces`, which must share the base address's host. In the Console the base address is **OTLP endpoint URL**, and the optional override is **Traces endpoint URL**.